**Newbie question: I copied a `thinking.type` value from a tutorial and the Claude Messages API answered with a 400. How do I know which values are legal?**

Ask the Models API. Each model's details include `capabilities.thinking.types`, where values such as `disabled` and `between_tools` carry a `supported` flag. When that flag is `false` for the value you put in `thinking.type`, the Messages API rejects the request with a 400 error. The tutorial may have targeted a different model: Claude Haiku 5.5 turns off thinking with `disabled`, Claude Sonnet 5.5 uses `between_tools`, and a model accepts one of these two or neither. Read the entry for your model first, and send a value only if it is marked as supported.